For the first stretch, a long-running member sync at a community choir management app works fine. It runs on GitHub Actions, reads its identity token from a file written when the job began, and loses access to the Anthropic organization when its credential comes up for renewal.

The file still holds a token that was already spent. Workload identity federation on Claude Platform exchanges a JWT for an access token, and by default it accepts a JWT carrying a `jti` claim only once. GitHub Actions tokens carry that claim. The SDK or `ant` CLI refreshes before expiry on its own, but each refresh needs an unused JWT. A workload that sets `ANTHROPIC_IDENTITY_TOKEN_FILE=/path/to/jwt` therefore writes a fresh JWT to that path at two moments: before each new process starts and before each refresh. The developer changes the job so that the file is rewritten at both points.